**`sharepoint_upload_file` and `sharepoint_update_file` as HTML publishing tools**

`sharepoint_upload_file` and `sharepoint_update_file`, two tools of the local Microsoft 365 connector, also publish HTML pages on SharePoint sites in Claude Desktop 19.9903.0 or later. Claude publishes a page by saving the file in the site's pages library, where the site's owner may first have to allow HTML files. In the connector entry's `toolPolicy` (its per-tool approval settings), an `"allow"` for either tool, given by name or by `"*"`, lets Claude publish without asking. An `"allow"` set earlier takes on this effect when a device updates.